The lead-finder skill in Anthropic's Small Business plugin points Claude to three places for trades and construction leads when it researches on the web: contractor license databases, permit filings, and builder association rosters. It singles out permit and license filings as "the most underrated source for trades." The reasons it gives are that these filings are public, that they are dated, and that a filing is itself a buying signal.